The most common way that Zoom REST API integrations and SDK backends fail is through token and scope errors, such as an invalid or expired access token or a token missing a required scope. That assessment comes from the Zoom plugin for Claude, a partner-built plugin in Anthropic's knowledge-work-plugins repository on GitHub. The plugin's general skill devotes a use-case guide to this failure pattern, titled "Token and Scope Troubleshooting (Highest-Frequency Pattern)".